"Do not send this draft unreviewed." That instruction ends a reviewer-facing note stating that the text is a draft for attorney review and that a licensed attorney must review it, edit it and take professional responsibility for it first. The note is not letter text: it appears separately from the body in chat and in internal previews, and it is removed before the letter is sent. Anthropic's litigation-legal plugin calls it the send gate, and the `/demand-draft` skill adds it to each demand letter draft.